**New to Managed Agents here. I read that an agent's state is gone once a session ends, so does the record of the conversation vanish then as well?**

It doesn't. Claude Managed Agents sessions are stateful resources, and their transcripts persist until you delete them. Ending a session doesn't remove its transcript.

Two separate things are involved. The agent's working state is what disappears at the end of a session, and each new session starts with a fresh context by default. To carry information forward, you use a memory store, a beta feature that gives agents memory across sessions. The transcript is the stored record of the session, and it remains until you take the step of deleting it. Managed Agents is not eligible for zero data retention (ZDR), except for self-hosted Managed Agents under Legacy ZDR.